The comparison bar chart pattern of the data-visualization skill, in the Data Analyst plugin of Anthropic's anthropics/knowledge-work-plugins repository, first sorts the DataFrame `df` by value for easy reading. It draws horizontal bars with `ax.barh`, colored from the skill's `PALETTE_CATEGORICAL` list of hex colors, and writes each value just beyond the bar's end.

```python
df_sorted = df.sort_values('metric', ascending=True)

bars = ax.barh(df_sorted['category'], df_sorted['metric'], color=PALETTE_CATEGORICAL[0])

for bar in bars:
    width = bar.get_width()
    ax.text(width + 0.5, bar.get_y() + bar.get_height()/2,
            f'{width:,.0f}', ha='left', va='center', fontsize=10)
```